**Can I quit Claude Code tonight and go through the Replay Theater steps tomorrow morning?**

You can't, because the replay won't survive the restart. Replay Theater, the mod that lets you page through Claude's file edits one diff at a time, holds its replay in memory and only for the current session. Two events wipe it: restarting Claude Code and reloading the plugin.

Inside a running session it lasts longer. The replay stays available until the next turn that edits files, and a turn with no edits leaves the previous replay in place. To review a run, open it with `/replay` before you close the session.